**Error: `is not in your role's availableModels allowlist`**

`is not in your role's availableModels allowlist` is the failure that a Claude apps gateway developer sees when they belong to both `team-platform` and `team-data`, receive only the `team-platform` policy because it matches first, and start a session on the data team's model id. The message can mislead: the model it names is Claude Code's default model, not the id the developer typed, such as `data-claude-opus-4-8`.